**Q: Our Claude apps gateway is on a recent build, yet it refused to boot over `disable_auto_updates` in the `desktop` block. I thought it tolerated keys it doesn't know?**

From Claude Code v2.1.295 it tolerates most new Claude Desktop keys, but it still fails at boot on a likely typo of a key you can set. Yours resembles `disableAutoUpdates`, and the error suggests a name. Fix it in `gateway.yaml`:

```yaml
desktop:
  disableAutoUpdates: true
```

A new choice in a known key's fixed list of values fails the same way. In either case, check whether the name or value is real in a newer Claude Desktop release. If it is, upgrade the gateway to the latest release. If it isn't, correct or remove it. Testing the policy catches these before you deploy.